Technical discussion, research, and proposal review on agent interoperability over the Model Context Protocol (MCP) take place in a weekly Working Session that lasts 30 minutes. To find the meeting, check meet.modelcontextprotocol.io, where it is published. The session is run for the MCP Agents Interest Group, which has Luca Chang (Amazon Web Services, @LucaButBoring on GitHub) as its Facilitator.